Claude's computer use tool and browser use tool differ in what they operate. The computer use tool works on a desktop environment, where it gives Claude screenshot, mouse and keyboard control. The browser use tool works on webpages: Claude can navigate them, read them and interact with them, and this happens in your own browser environment. Both are features of Claude Platform.